Marcus runs the close for a logistics company and built a dashboard in Claude that pulls numbers from the company ledger. He shared it with four teammates. Three saw the numbers, while a newly hired analyst could open the page but couldn't load its data.

The cause is how shared dashboards get their data. Slides and dashboards made in Claude are shared the same way as a doc, with the Share button. By default, though, a shared dashboard loads its data through each viewer's own connections, so every person needs the ledger connected too. A connector is what gives Claude access to a tool such as the ledger, and it works through that person's account. The new analyst needs to connect the ledger for herself before the dashboard can load data for her.